Meeting financial-grade governance and auditability was the purpose behind an architecture and an agent platform built at Mizuho Financial Group. The architecture is called AI Oriented Architecture (AIOA). Tatsuto Fujii and Kentaro Someya, whom the Code with Claude session description credits with building them, are the presenters of the session that covers how AIOA and the agent platform address those requirements.